**Does the default workspace show up in response headers at all?**

*I've always thought of the default workspace as "no workspace." Since we never created any others, I expect Claude API responses to carry no workspace info. Correct?*

No, the default workspace is reported like any other. Claude API responses carry an `anthropic-workspace-id` header whose value is the ID, prefixed `wrkspc_`, of the workspace that the API key or access token resolved to, and that includes the default one. It arrives alongside two other identifying headers:

```http
HTTP/1.1 200 OK
request-id: req_018EeWyXxfu5pfWkrYcMdjWG
anthropic-organization-id: 0d0e7a3b-52f1-4c7e-9a51-3f6f2f7c1b9e
anthropic-workspace-id: wrkspc_01JwQvzr7rXLA5AGx3HKfFUJ
```

You'll find it missing only when the credential resolves to no workspace, as on Admin API requests, or when the request fails before authentication finishes, as with a 401.